Answering "Can we serve forty guests on Friday?" takes a catering assistant two separate calls, one against a menu server and one against a staffing server, with glue code merging the replies.

One request can reach both. The MCP connector, a Messages API beta for remote Model Context Protocol (MCP) servers, takes one definition per server in `mcp_servers` and one `mcp_toolset` per server in `tools`, matched by `mcp_server_name`. Send an MCP beta header the platform accepts, such as `mcp-client-2026-11-21`.

```json
{
  "model": "claude-opus-5-6",
  "max_tokens": 1000,
  "messages": [{"role": "user", "content": "Can we serve forty guests on Friday?"}],
  "mcp_servers": [
    {"type": "url", "url": "https://mcp.example1.com/sse", "name": "mcp-server-1", "authorization_token": "TOKEN1"},
    {"type": "url", "url": "https://mcp.example2.com/sse", "name": "mcp-server-2", "authorization_token": "TOKEN2"}
  ],
  "tools": [
    {"type": "mcp_toolset", "mcp_server_name": "mcp-server-1"},
    {"type": "mcp_toolset", "mcp_server_name": "mcp-server-2", "default_config": {"defer_loading": true}}
  ]
}
```

Every server keeps its own URL, name and token. Toolsets are configured independently, which is why only the second one sets `defer_loading` here.